Shortly after IT tightened settings on company laptops, Noor, an operations analyst, found her Cowork session refused. She was using Desktop signed in to claude.ai, with the session running directly on her own machine.

The cause is Claude Code's `allowedProviders` key (v2.1.285 or later), which limits the API providers a managed machine may use. Under Noor's conditions, a Cowork session counts as the `"anthropic"` provider. If an MDM policy or managed settings file leaves `"anthropic"` out of the list, the session is refused. Her IT team had listed only `"bedrock"`, and adding the value admits her session:

```json
{
  "allowedProviders": ["bedrock", "anthropic"]
}
```

IT has a trade-off to weigh. Once `"anthropic"` is included, the list also allows sessions sent to Anthropic directly, not just local Cowork sessions like Noor's.